**`limit` and `page` on List Events (Amazon Bedrock)**

`limit` and `page` are the optional pagination parameters of the beta List Events endpoint for Managed Agents sessions on Amazon Bedrock. `limit` sets the maximum results per page, and both its default and its ceiling are 1000. `page` is an opaque cursor whose value comes from the `next_page` field of a previous response.

```
GET /anthropic/v1/sessions/{session_id}/events?limit=100&page={next_page}
```

Here `{next_page}` stands for the cursor string that the earlier response returned.